An employee who lacks access to something in QuickBooks cannot view it through Claude either, because existing permissions carry over. Whether conversations are used to improve Claude is the business owner's choice, and Anthropic's default on Team and Enterprise plans is not to train on them. These statements come from Anthropic's Lina Ochman, in "What 1,000 small business owners taught us about AI," dated September 10, 2026.